`<summary>` and `<intent>` are the two XML tags that define the output format in Anthropic's example ticket routing prompt for Claude. The first holds a one-sentence summary of the request, and the second holds the classification label. Order is specified, with the summary always ahead of the intent. The prompt closes with this reminder:

```
Remember to always include your one-sentence summary before your intent output. The summary should be enclosed in <summary> tags and the intent in <intent> tags. Return only the summary and the intent.
```